Priya maintains an internal tool built on the Claude Agent SDK for Python. While browsing the SDK's GitHub repository, anthropics/claude-agent-sdk-python, she noticed a file in a hidden folder that seemed to describe an assistant of some kind. She wondered whether it was a real feature she should adopt or only scaffolding for the project's own checks.

The file is `.claude/agents/test-agent.md`, an agent definition file. It defines an agent named `test-agent`, and its description field answers her question directly: "A simple test agent for SDK testing". The agent is a test fixture, meaning a small, fixed piece of setup that exists so the SDK can be tested.

She confirmed this by reading the first lines of the file:

```markdown
---
name: test-agent
description: A simple test agent for SDK testing
tools: Read
---
```